# How to Move a C# Request from the Non-Beta Endpoint to the Beta Endpoint

Context editing is a beta feature of the Claude API. Adding it to a request built with the Anthropic C# SDK means changing the client path and the request types together.

**1. Change the call path.** Calls under `client.Messages.*` work with non-beta types from `Anthropic.Models.Messages`. Calls under `client.Beta.Messages.*` work with types from `Anthropic.Models.Beta.Messages`. Context editing needs the second path.

**2. Change the import.** `Anthropic.Models.Beta.Messages` supplies the context-editing and compaction configs, along with `BetaMessage`, the `BetaTool*` classes, `Speed`, `BetaRequestMcpServerUrlDefinition` and a beta `MessageCreateParams`. Constants shared among beta features sit one level up, in `Anthropic.Models.Beta`.

```csharp
using Anthropic.Models.Beta;
using Anthropic.Models.Beta.Messages;
using Anthropic.Exceptions;
```

**3. Confirm which `MessageCreateParams` you are building.** The name exists in both message namespaces, so the code can look unchanged while referring to a different class. A `client.Beta.Messages.*` call takes the beta class, and any call that stays on `client.Messages.*` keeps the non-beta class.

**4. Add the feature settings** to the beta request:

```csharp
ContextManagement = new BetaContextManagementConfig
{
    Edits = [new BetaClearToolUses20250919Edit
    {
        Trigger = new BetaInputTokensTrigger(30000),
        Keep = new BetaToolUsesKeep(3),
        ClearAtLeast = new BetaInputTokensClearAtLeast(5000)
    }]
},
Betas = ["context-management-2025-06-27"]
```

`Trigger`, `Keep` and `ClearAtLeast` are optional.

**5. Keep the error-handling import.** Catch blocks that name `AnthropicRateLimitException`, `Anthropic5xxException` or `AnthropicApiException` get those types from `Anthropic.Exceptions`, which is separate from both message namespaces.